**Q: What JSON format does Claude Code want from my AWS credential export script? And once it has those credentials, are the bash commands Claude runs locked to them too?**

The `awsCredentialExport` setting names a command that prints AWS credentials as JSON for Claude Code's Amazon Bedrock calls, and Claude Code accepts two layouts from it: the shape `aws sts` outputs, and the flat shape that `aws configure export-credentials` outputs. Either one works.

On your second question, no. Claude Code scopes the exported credentials to its own Bedrock client. The shell commands Claude runs can still see your ambient AWS credentials, so setting `awsCredentialExport` does not hide the credentials already in your environment from those commands.